**We'd like to trial Enterprise Frontier Safeguards before provisioning a bucket. Can I leave Sealed Safety Data storage blank for now?**

You can't skip it. On a workspace's **Enterprise Frontier Safeguards** card, the **Sealed Safety Data storage** setting is required. It determines where Anthropic sends Sealed Safety Data, the prompts, responses, and model reasoning encrypted in Anthropic's format for automated safety monitoring. The only option it offers is your own storage, with no Anthropic-managed choice to start on, so you need a bucket in your own cloud account first. EFS is in beta. The card's other setting, **Safety Case and Transcript storage**, is the one that's optional, and only on Claude Platform.